Calls that originate in code Claude wrote, through programmatic tool calling, are excluded from async tools in the Claude Messages API. A developer answering one of them has to supply a final result and can't mark the `tool_result` block with `status: "running"`. If a running result is sent anyway, the API refuses the request before it calls Claude and returns a 400 error whose message includes ``a `tool_result` for a call made by a program``.